**How to Prepare for Using the Oxford Economics Connector with Claude**

These steps are for an organisation considering the Oxford Economics plugin, which the Claude marketplace lists as an MCP connector between Claude and Oxford Economics content.

1. **Check that the subject matter fits.** According to its listing, the connector gives Claude access to the research, reports, and economic data and forecasts of Oxford Economics. It is meant to help with questions about economies, markets, sectors, and regions, so compare those four areas with the questions your colleagues ask.

2. **Decide whether you trust the developer.** The listing carries this warning: "Only use plugins from developers you trust." It goes on to explain that the tools developers make available are outside Anthropic's control. Anthropic cannot verify that the tools will work as intended, and it cannot verify that they will stay the same.

3. **Ask Oxford Economics about your account.** The listing directs organisations to contact Oxford Economics about upgrading their account for MCP access. The address it gives for this is https://www.oxfordeconomics.com/ai-data-solutions/. The account in question is your organisation's, and the party to approach is Oxford Economics.

4. **Find the plugin's page.** The listing is at https://claude.com/marketplace/plugins/oxford-economics, and it includes an "Add to Claude" link that opens in a new tab.